**Q: During our Claude for Government pilot, Claude Code asked users to trust a short string of characters. What is it, and what should I tell them as the admin?**

That string is the first 16 characters of the SHA-256 fingerprint of the gateway's TLS certificate. Claude Code, in early access in Claude for Government, shows it the first time each user connects to the gateway from a device and asks them to trust it.

Your Anthropic representative provides the expected fingerprint. Publish it to users with the rollout, and publish it again when the certificate is renewed. Tell users to ignore colons and letter case when comparing. If your network inspects TLS connections to the gateway, users behind the inspection see a different certificate's fingerprint, which you also need to publish.